An architect named Rafael keeps a separate folder on his laptop for each client. One client wants metric units and formal reports, while another wants short memos. Putting all of this into his Claude Cowork global instructions, which apply to every session, would mix the projects together.

Folder instructions are the better fit. They add project-specific context to Cowork when you select a local folder on desktop, so the context for the metric-units client comes with that client's folder. Local file access needs the Claude Desktop app for macOS or Windows, open and connected, and a paid Claude plan.

Rafael isn't the only one who can change these instructions. Claude can also update a folder's instructions on its own during a session.